**Q: I saw a plugin called Confident AI Client in the Claude marketplace. Is it for admin work, like handling team members and keys, rather than something else?**

Yes, administration is what it covers. Confident AI Client, listed at claude.com/marketplace/plugins/confident-ai-client, provides skills for managing Confident AI resources programmatically. Its marketplace listing names six areas: organizations, projects, members, roles, governance policies, and API keys. The skills do this work with the Confident AI Admin SDK, which the listing identifies as `confidentai`. If you want to manage a Confident AI organization's members and roles, or its projects and API keys, through code, those tasks fall within what the plugin describes.